Whether a printed answer area gets ruled lines depends on the answer type and the grade. Lines belong beneath full-sentence answers and nowhere else, and they are spaced evenly. Students in K–5 get them without a request, while grade 6 and above needs either a teacher's request or an answer box flagged `ruled: true` in the lesson content file `lesson.json`. Math work is left unruled and open, though a math task answered in writing is handled under the same line rules as other written responses. Claude applies this on Design pages under Anthropic's `k12-lesson-plan-creation` skill.